**Raising the file size limit won't fix this label result (Inference hooks)**

When an upload's Microsoft Purview label data, or the structure around it, needs more than Anthropic's read allows, the organization's file size limit plays no part. The file frame reports `unreadable` with `reason` `too_large`. Other file-side obstacles get their own reasons in Claude Enterprise file checks (beta). A damaged file gives `damaged`. An older binary Office file with no readable label gives `legacy_binary`, whereas one with a readable label has type `found`. Encryption or rights protection is reported, though not for every such file, as `encrypted`.